**White or dark numbers inside colored bars**

Kwame, a data journalist, keeps squinting at his bar charts to decide whether the numbers inside orange and teal bars should be light or dark. His design desk prefers to judge legibility with APCA, a text-contrast measure.

The dataviz skill bundled with Claude Code covers this. Claude Code 2.1.309 (October 22, 2026) updated it in three ways. It accepts APCA as a text-contrast measure, while keeping WCAG 2 ratios where AA conformance is required. Its palette validator scripts gained a function for the check:

```
apca(text, background)
```

It also says whether a label inside a colored chart fill should be white or near-black. Kwame can ask Claude Code to check his bar labels with the skill and get a white or near-black recommendation for each fill.